Financial accounts and investments, contracts and legal documents, health or medical information, and apps that hold other people's personal information are among the things Anthropic strongly advises keeping away from Claude's direct control of the screen. For banking, healthcare, and government apps, the recommendation is to withhold access permission. This guidance concerns computer use, the beta capability in Claude Cowork and Claude Code that Claude Desktop (macOS and Windows) offers on Pro, Max, and Ultra plans.